Priya maintains a build script that runs Claude Code non-interactively with `-p`, and her agent definitions had grown into a long JSON string pasted straight into the command line. Every edit meant fighting with shell quoting, and she wanted the definitions in a file she could review like any other.

Claude Code's `--agents` flag fits this need. Version 2.1.281, released on September 23, 2026, improved `--agents` so that it took the path to a JSON file in addition to inline JSON. The file form applies when the flag is used together with `-p`, which matches Priya's script, so she can move the JSON into a file and pass that file's path. The same release also began allowing an agent whose `prompt` is empty. Running `claude --version` tells her whether her installed version is 2.1.281 or later.